An exam publisher stress-tests its question bank by having a Claude model answer every item, then comparing the replies with the answer key to flag questions for an editor. The bank is enormous, and running it all through Claude Opus 5.5 looks too costly.

Because each reply is checked against a key, Claude Haiku 5.5 is worth trying on Claude Platform. Anthropic's GPQA Diamond benchmark results show the tradeoff. At `medium`, its default effort level, Haiku 5.5 reached 85% accuracy. Claude Opus 5.5 and Claude Sonnet 5.5 each reached 91%. Per correct answer, Haiku 5.5 cost about a twentieth as much as Opus 5.5 and about a tenth as much as Sonnet 5.5.

The publisher runs a sample of its own questions on all three models, computes cost per correct answer, and decides whether the accuracy gap matters to its editors.